**The mapping is right, but the seats keep the old values**

Yesterday Rubén, an IT generalist at a media agency, corrected which OneLogin field supplies the email for Claude. He left it overnight, expecting existing accounts to catch up. They still carry the wrong values.

After an attribute mapping changes, a full re-sync is required. An incremental sync will not update existing records, so the provisioning cycle must be fully restarted. For Enterprise plans and Console organizations using SCIM provisioning (seats created from OneLogin profiles), Rubén has two routes:

- **Full sync:** in the Claude app's Provisioning tab, look for a Re-sync or Sync All option and run it.
- **Individuals:** go to Users → [User] → Applications, find the Claude app, and use Re-provision.

If the re-sync doesn't appear to trigger, he can try removing the affected people from the app and re-assigning them. Afterwards he checks the OneLogin provisioning activity log for errors.